The memory tool of the Claude API (`memory_20250818`) saves notes for later sessions, and it did not reduce the context of the session that wrote them in the Claude Cookbook context engineering demo (March 2026). Session 1 rose from 3,296 to 168,218 tokens after four file reads. It ended after 8 turns with peak and final context both at 171,935 tokens and 0 context events. Compaction, which summarizes the window, and tool-result clearing, which drops old re-fetchable results, are the strategies that operate on the current context.